**One old model ID in a config file**

Each hotel in a chain picks the model for its concierge bot in a settings file. Some refusals at most hotels carry a retry token, but one property never gets any, so the developer checks its model ID first.

That check is sensible because fallback credit, the Claude Platform beta in which a refusal returns a token for a retry on another model to redeem, works only on these ten models:

- claude-opus-5, claude-opus-5-5, claude-opus-5-6
- claude-sonnet-5-5, claude-sonnet-5-6
- claude-fable-5, claude-fable-5-1, claude-fable-5-2
- claude-mythos-5-1, claude-mythos-5-2

If any other model refuses, `stop_details.fallback_credit_token` and `fallback_has_prefill_claim` both come back `null`. Switching the property to a listed model removes that obstacle. It doesn't guarantee a token, since other conditions still apply: for example, the request can't be part of a batch.